**Has Pensive's AI TA been written up in any academic research?**

It has. Pensive co-founder Yoonseok Yang published a paper with UC Berkeley researchers at SIGCSE 2025, which Anthropic's case study on Pensive describes as a top conference in computer science education. The paper presented the results of deploying the Pensive AI TA, the company's AI teaching assistant, in a CS1 course at UC Berkeley with 800 students. Yang summarized the outcome this way: "Pensive significantly increased student satisfaction, collaboration, and question volume." Pensive uses Claude for most of its product features.